The `frontend-scaffold-template` directory belongs to anthropics/riv2025-long-horizon-coding-agent-demo, an Anthropic GitHub repository built for the AWS re:Invent 2025 demo. It holds a React + TypeScript + Vite template. According to its README, the template is a minimal setup to get React working in Vite with HMR (hot module replacement) and some ESLint rules. The repository is archived and no longer maintained, and its code is provided as-is for reference.